Developers who want an AI agent to help integrate the Scandit Data Capture SDK can find a plugin for that purpose in the Claude marketplace. Its listing describes the contents as "AI agent skills for integrating the Scandit Data Capture SDK." The plugin that carries these skills appears in the marketplace under the name Scandit SDK, at claude.com/marketplace/plugins/scandit-sdk.